# Two families of SSH errors in Claude Desktop: identity and encryption method

Some SSH connection messages in Claude Desktop concern who the machine is, and others concern which encryption method is in use. The remedies are different.

**Identity.** `Host key changed or not trusted`, `Host key changed`, `<host>’s host key is not trusted`, `<host>’s host key has changed`, `SSH host key verification failed` and `Host denied (verification failed)` all report that Desktop refused the host key, which is the key a machine presents to identify itself. That key needs checking before you connect again.

**Encryption method.** The second family includes a warning that Claude may stop connecting to a host, `Incompatible SSH server`, `Ask <host>’s admin to update its SSH server`, `DSA keys not supported` and `Add a newer SSH key on <host>`. Here the SSH server or your own key needs a different encryption method. **Details** in the warning, or **View details** in the error, shows which method is at fault:

- `SSH key exchange` or `no matching key exchange` calls for adding a key exchange method to the SSH server.
- `no matching` followed by `host key`, `cipher` or `MAC` calls for asking the server's administrator to update its SSH server.
- `SSH key type ssh-dss (DSA)`, or an error about DSA keys, points at your sign-in key. Run `ssh-add -l`. If it lists your DSA key, add an ECDSA key. If it doesn't, follow the steps under **Details** or **View details**.

In the DSA case, the old key stays where it is, including in your SSH agent, because the agent may hold your only copy. After any encryption change, quit and reopen Claude Desktop.